**What happens when a Zoom listener omits a pure virtual method**

Leaving out even one pure virtual method from a Zoom Meeting SDK listener class on Windows stops the build. The compiler names the class, for example `AuthServiceEventListener`, and after the line `note: due to following members:` it lists the methods that are still abstract. According to the partner-built Zoom plugin's guide in `anthropics/knowledge-work-plugins`, missing implementations are the cause of this message, which is error C2259, "cannot instantiate abstract class".